**Q: We point Claude Desktop at the Claude API directly. Which Anthropic host does the firewall team have to open?**

Open `api.anthropic.com`. When Claude Desktop on third-party (3P) uses the Claude API as its inference provider, that host carries model inference, so conversation content goes there. The same host also handles the token exchange, renewal, and revocation for browser sign-in.

Add it to your perimeter firewall, meaning the corporate network control over what the device can reach. Traffic is HTTPS on port 443, and you allowlist it by hostname (SNI), with no path-level rules required. If users sign in through the browser instead of using a static key or credential helper, `platform.claude.com` and further sign-in hosts are needed as well.